# Decision guide: write your own compaction or use the Claude API's?

An agent built on the Claude API accumulates tool results, reasoning and user messages until the context window fills. Compaction answers this by swapping the earlier conversation for a summary. There are two ways to get it.

**Hand-built compaction** is about 25 lines of Python in its minimal form. Your code turns the messages into a plain-text transcript, sends that transcript to the model with a request to summarize it, and starts a new message list holding nothing but the summary. The agent continues from there.

**Native compaction** is the `compact_20260112` context edit, used with the beta `compact-2026-01-12`. The API itself produces the summary that replaces the earlier conversation.

| Question | Minimal hand-built version | Native `compact_20260112` |
|---|---|---|
| What starts it? | Your code calls the function. | It triggers automatically at a token threshold. |
| Is there a size floor? | The sample function sets none. | The threshold must be at least 50K tokens. |
| What form does the summary take? | It is a plain user message. | It is a typed `compaction` content block that slots natively into the conversation. |
| What happens to tool use? | Calls and results are flattened to text lines. | Tool-use pairing is handled across the summary boundary. |

Choose the hand-built version to study the mechanism. It runs on very small inputs: the Claude Cookbook's demo (published March 20, 2026) compacted a conversation of about 741 tokens. Choose the native edit for a long-running agent that calls tools, since it is the robust, tested implementation. Either route costs inference for the summary and may lose exact phrasing or specific numbers.